**Briefing: questions a security team might ask about JupiterOne in Claude**

*What does JupiterOne hold?*
By the account in its Claude marketplace listing, JupiterOne is an agentic risk management platform built around a queryable graph. Cloud resources, identities, devices and vulnerabilities are mapped into that graph, and so are the relationships among them.

*What does adding the connector to Claude offer?*
It offers a natural-language way to work with JupiterOne. The listing says that users can ask questions about their agentic security and IT asset graph and can also manage alerts, rules and dashboards.

*Whose permissions apply when the connector acts?*
The user's own permissions apply. JupiterOne's listing states: "Every action runs with your existing JupiterOne user permissions." The wording covers every action and names no exception.

*Can the team look at integrations from Claude?*
Yes, reviewing integration ingestion status is one of the connector's stated uses. Five tools relate to integrations:

- `get-integration-definitions`
- `get-integration-instances`
- `get-integration-events`
- `get-integration-job`
- `get-integration-jobs`

*Do those integration tools follow the same permission rule?*
They do, because the statement about permissions applies to all of the connector's actions. A request that uses `get-integration-jobs` runs with the requesting user's existing JupiterOne user permissions, as does a request to manage a dashboard or a rule.